Getting better output from an AI while staying in control of one's own work and decisions is the purpose of a set of seven habits for scientists. They are not tied to a single product or task, and they carry over to whichever AI tool is in use. These habits are taught in "Build good habits for working with AI," part of AI Fluency for Scientists, a beta course on Claude Academy.